The Claude Tag API, announced by Anthropic on October 23, 2026, lets an organization manage Claude Tag's Slack settings from code. It was released in beta for Claude Enterprise accounts. Anthropic's changelog entry for it lists Slack as the surface, IT and admins as the department, and Enterprise as the account type.